**Q: Our Claude Enterprise MCP tunnel already works in one cluster, so I figure I can skip most of the Helm setup for the next cluster and reuse my working directory. Right?**

Neither shortcut fits the procedure. Read the best practices for several installs, then work through three stages:

1. Meet the Helm prerequisites for the new cluster, including its own IP allowlist entry and outbound connections.
2. Choose `gateway.replicaCount` (2 by default) for each cluster so that all installs total at most three tunnel clients, and apply the change in any existing cluster whose count changes.
3. From a new directory, follow the Helm setup from start to end with that count.

Some setup steps differ for another install of an existing tunnel, and the Helm setup instructions mark each one.